Before handing tide tables to an agent, the two founders of a surf-forecast app are still choosing where to run it. One asks which platforms let them attach files, and the other asks whether a finished session clears itself away.

Adding files to Claude Managed Agents is in beta, under the header `managed-agents-2026-04-01`, on four platforms: the Claude API, Amazon Bedrock, Claude Platform on AWS, and Claude Models on Google Cloud (Anthropic managed). Files are uploaded through the Files API and mounted in the session's sandbox, except on Amazon Bedrock, where sessions get files without the Files API.

As for the second question, sessions are stateful resources, and transcripts persist until you delete them. The feature is not eligible for zero data retention (ZDR), except for self-hosted Managed Agents under Legacy ZDR.